**When a citation quotes more than the answer used**

An answer from `claude-opus-5-6` might mention only API keys while its citation's `cited_text` field also includes a sentence about rate limits. This happens in the Claude Messages API when both topics share one text block inside a `search_result`, the block type that supplies your documents for citation. A citation cannot select part of a block, so the whole block comes back. The fix is to divide the result's `content` array into smaller, focused entries, because the text block is the minimal citable unit.